**Worked example: attaching a CMEK key to a Claude Platform workspace**

An Organization Admin named Priya has added an AWS KMS key as a customer-managed encryption key (CMEK) in the Claude Console and verified it. She now wants it to protect a new workspace.

Before clicking anything, she confirms that she has the right key and the right workspace in mind. The attachment is one-way: once made, the key can't be taken off the workspace, and no other key can take its place. She also reminds the AWS team that deleting the key would leave Anthropic unable to recover the data it protects.

On the Data retention page, she picks the workspace from the dropdown menu at the top. Under **Encryption key** she selects the key and clicks **Save**. She ticks the checkbox stating that she has read the CMEK documentation and clicks **Confirm**. The Console responds with **Workspace settings updated.**

Had her organization used legacy zero data retention (Legacy ZDR), two extra actions would have been needed. She would have selected **Standard data retention** after choosing the workspace, because **Encryption key** doesn't appear until then, and she would have clicked **Accept** on the data retention terms after **Save**.

For evidence from the AWS side, Priya turns to her cloud provider's audit log. Anthropic's calls to the key show up there once the key takes effect.